Priya maintains a mobile app, and she has just spent a long afternoon with Claude Code untangling a build problem. Along the way she explained several things about the project that she doesn't want to explain again tomorrow.

The claude-md-management plugin, in Anthropic's claude-plugins-official GitHub repository, has a slash command for this moment. At the end of the session she types:

```
/revise-claude-md
```

The command's description reads "Update CLAUDE.md with learnings from this session". CLAUDE.md is the file that holds a project's memory and forms part of Claude's prompt. The command tells Claude to review the session for learnings about working with Claude Code in this codebase, then update CLAUDE.md with context that would help future Claude sessions be more effective. The plugin's README recommends it when a session revealed missing context.